**Should I JSON-parse the body first and then validate it, or the other way round? This is for Claude Managed Agents webhooks.**

The SDK helper does both in one call. `unwrap()` checks the signature and returns the parsed event. Go spells it `Unwrap()` and Rust calls it `verify()`. It exists in every SDK except C#.

It reports an error in two situations: the signature is invalid, or the payload is more than 5 minutes old. Pass it the request headers along with the body, because each delivery in the Managed Agents beta carries `webhook-id`, `webhook-timestamp`, and `webhook-signature`. Also set `ANTHROPIC_WEBHOOK_SIGNING_KEY` to the endpoint's `whsec_` secret so the helper can verify.